**Pull request description: accept ES256 ID tokens from Sign in with Claude**

**Problem.** Both of our JavaScript apps reject the ID token after a user signs in with Claude. Each library expects RS256, and the tokens arrive signed with ES256.

**Change.** Both libraries can verify ES256, and both use the same setting name, `id_token_signed_response_alg`. Only its location differs.

For the app on `openid-client` v5, it goes in the client's metadata:

```js
{ id_token_signed_response_alg: "ES256" }
```

For the app on NextAuth.js v4, it goes in the provider's `client` option:

```js
client: { id_token_signed_response_alg: "ES256" }
```

**Scope.** Nothing in the Claude Console changes. These lines affect which algorithm each library accepts, and Anthropic continues to sign as before.

**What reviewers should confirm.** The signature is how an app establishes that an ID token is real and came from Anthropic, so this change keeps verification on and corrects the expected algorithm. Passing the signature check is not the last step. Please confirm that each app goes on to check the ID token's claims.

**Risk.** Signing in with Claude is a Beta Service, meaning prerelease software. It is provided under our agreement with Anthropic (the Commercial Terms of Service are one example of such an agreement) and the Service Specific Terms. Its endpoints, parameters and behavior can change during the beta, and it might not be suitable for production use. The release owner should weigh that before enabling the sign-in option for customers.